**Q: We've rolled out a bunch of connectors, skills and plugins, and honestly I have no idea which ones people touch. Does the Claude API report on that?**

A: It does, through three of its beta organization analytics endpoints, each covering a given day:

```
GET /v1/organizations/analytics/connectors
GET /v1/organizations/analytics/skills
GET /v1/organizations/analytics/plugins
```

Get Connector Usage returns usage per connector, and Get Skill Usage returns usage per skill; both use cursor-based pagination, so results come in pages tracked by a cursor. Get Plugin Usage returns both install and invocation usage for each plugin. Anthropic's API reference describes the plugin endpoint simply as having pagination, without the "cursor-based" wording it applies to the other two.